If checking the declared and installed versions shows that a Python project already has `anthropic` 1.x, the pin can stay as it is. Code written for 0.x of the Claude API SDK may still be in the repository, though, and it needs the same fixes as in any upgrade. The job then shrinks from a full 0.x to 1.x upgrade to a call-site cleanup with no dependency bump.